**Apple App Attest events in the Claude Compliance API: where are the client, device key and workspace details?**

They sit in the optional `event_data` object. A `platform_app_attest_authentication` activity, returned by `GET /v1/compliance/activities`, records an attested mobile device trying to exchange an Apple App Attest assertion for Anthropic API credentials. Its `event_data` can hold three fields:

- `external_client_id` is the registered external client that the device presented, for example "clid_01HXZ4J2N8K5P7R9T3V6W1Y4M0".
- `kid_hash` is a truncated hash of the device's attested key identifier, so it is not the full identifier.
- `workspace_id` is the tagged ID of the workspace that the minted token is bound to.

Each of the three is optional and nullable, and `event_data` itself can be missing or null. For this activity type, the workspace ID is found inside `event_data`.